**Voyage embedding models in the Claude Cookbooks: which ones, and what sizes?**

The Claude Cookbooks embeddings guide lists two models that Voyage AI recommends, `voyage-2` and `voyage-code-2`. They differ both in context length, the limit that input text has to fit within, and in embedding dimension, the count of floating-point numbers in each vector.

| Model | Context Length | Embedding Dimension |
| --- | --- | --- |
| `voyage-2` | 4000 | 1024 |
| `voyage-code-2` | 16000 | 1536 |

So a text embedded with `voyage-2` comes back as 1024 numbers, while `voyage-code-2` produces 1536 numbers per text and has the longer context length of 16000, compared with 4000 for `voyage-2`.